**Can a running session be moved to a newer model?**

No. In Claude Managed Agents (beta), an existing session can't change its model, and that matters when the agent's model reaches retirement. From then on, every new turn in that session fails. The remedy is a new session, created with the agent after it has been updated to a supported model. A client that watches the event stream can recognize the situation by a `session.error` event whose type is `model_request_failed_error`.